The `workflow_run.created` event in Claude Managed Agents shows a workflow run's name, description, and phases as the run starts. A workflow run (beta) is the execution of an agent-written program that runs many agents, and phases are its named stages. The event arrives on the session's event stream. To stop a run, including one that you didn't approve, ask the agent to stop it.